Every Monday, the operations supervisor at a plumbing company checks on a mixed group of vehicles, some of them electric. He wants to know how last week's trips went, how drivers behaved, and which vans need attention in the shop. The company tracks its fleet in MyGeotab, and he asks whether he can review all of this through Claude.

The MyGeotab MCP plugin in the Claude marketplace covers those subjects. According to its listing, it lets users monitor vehicles and analyze trips and driver behavior. The listing also names five areas that users can keep track of across their fleet in MyGeotab: safety exceptions, diagnostics, maintenance, EV (electric vehicle) charging and compliance. The plugin does this by bringing live MyGeotab data into Claude, and the supervisor would start from the listing's "Add to Claude" link.